**Enabling HIPAA is one-way and resets settings**

Enabling HIPAA on a Claude Enterprise organization is a one-way decision. Once HIPAA is enabled and the Business Associate Agreement (BAA) is accepted, the change can't be reversed from organization settings. It also resets certain settings across the organization, returning some configurations to their defaults. The onboarding modal and the Implementation Guide, which is downloadable during the flow, detail what changes.